A ski resort operator keeps two separate installations of its lift-ticket support agents. One sits on release 0.16.0 behind a corporate firewall. The other is on 0.17.0. The team wants to know which one needs network work before the upgrade.

For self-hosted Claude Managed Agents, the proxy, firewall, and model gateway checks apply under two conditions together: the upgrade starts from release 0.16.0 or earlier, and traffic to or from the server passes through a proxy, firewall, or model gateway. Only the 0.16.0 installation meets both.

That installation has two directions to review. The first is traffic to the server, where rules for `/cma-onprem/` paths and a redirecting Kubernetes dispatcher address can make requests fail. The second is traffic from the server to the inference provider, where injected `cache_control`, filtered Claude API requests, or a gateway that rejects streaming or web tools can make model calls fail.